With an hour left before sending an objection letter, Daniel, an in-house attorney at a car rental company, cannot check every citation equally. He needs to know which ones to look at first.

The subpoena-triage skill in Anthropic's claude-for-legal repository (litigation-legal plugin) tells Claude to tag every rule reference, case, statute and regulation in the triage output by origin:

- `[Westlaw]`, `[CourtListener]`, `[Trellis]`, `[Descrybe]` or the MCP tool name, for citations retrieved from a legal research connector
- `[web search — verify]` for web search results
- `[model knowledge — verify]` for citations recalled from training data
- `[user provided]` for citations the user supplied

The skill says that citations tagged `verify` carry higher fabrication risk and should be checked first, so Daniel starts there. It also says never to strip or collapse the tags, because they are counsel's fastest signal of what to verify before asserting it in objections or filings.